Some FactSet tools for Claude have short, abbreviated names, such as `FactSet_QFL`, `FactSet_RBICS` and `FactSet_GeoRev`. Others are written out in words: `FactSet_SupplyChain`, `FactSet_CalendarEvents`, `FactSet_People`, `FactSet_EntityReference`, `FactSet_UnstructuredContent` and `FactSet_TermsConditions`. These nine share one tool list in the Claude marketplace, on the page for FactSet's financial data and analytics called FactSet AI-Ready Data.